# Code review: a request body for Update Google-Managed Data Controls

A teammate submitted the JSON body below for the Claude API's beta endpoint `POST /v1/user_profiles/{user_profile_id}/providers/google/data_controls`, which edits a user profile's key and bucket settings for Claude on Google Cloud's Agent Platform. The stated goal was to remove the EU encryption key, keep the existing US key, and point the US region at a new bucket.

```json
{
  "cmek": {"type": "disabled"},
  "storage": {
    "type": "enabled",
    "buckets": {"us": {"project_number": 123456789012, "bucket_name": "example-new-bucket"}}
  }
}
```

**Blocking: `cmek` removes too much.** `cmek` is the customer-managed encryption key control, and its `disabled` type turns the control off and removes every region's key, including the US key. The `enabled` type is the one that changes keys while the control is on.

**Blocking: `project_number` has the wrong JSON type.** A bucket reference (`BetaGoogleManagedBucketReference`) has two fields, both strings. `project_number` is the number, written in decimal, of the Google Cloud project holding the bucket, and it needs quotes. `bucket_name`, the bucket's Cloud Storage name, is fine as written.

**Correct as is: the `storage` type.** For the customer-owned storage control, `enabled` either turns the control on or changes its buckets when it is already on. Its `disabled` type mirrors the `cmek` one, turning the control off and removing every region's bucket.

Suggested revision, with placeholder bucket values:

```json
{
  "cmek": {"type": "enabled", "external_key_ids": {"eu": null}},
  "storage": {
    "type": "enabled",
    "buckets": {"us": {"project_number": "123456789012", "bucket_name": "example-new-bucket"}}
  }
}
```